A museum's audio-guide generator writes exhibit narration through the Claude API, and it has worked for months with a key beginning `sk-ant-api03-`. Its developer adds a small script to list who signed in and changed settings last week, points it at `/v1/compliance/*` with that same key, and gets no data back.

The key is healthy but is the wrong kind. A regular Claude API key (`sk-ant-api03-...`) authenticates calls to Claude models only. The Compliance API, which serves the `/v1/compliance/*` endpoints and the Activity Feed of organization events, does not accept it.

The narration service can keep its key. The new script needs a second credential: a Compliance Access Key (`sk-ant-api01-...`) or an Admin API key (`sk-ant-admin01-...`). On Claude Platform on AWS and Claude Models on Google Cloud (Anthropic managed), the platform's credentials replace a key.